Claude 4-series models supply six of the model IDs supported by structured outputs, the feature that takes a JSON schema for Claude's output:

* Opus: `claude-opus-4-8`, `claude-opus-4-7`, `claude-opus-4-6`, and `claude-opus-4-5-20251101`
* Sonnet: `claude-sonnet-4-6`
* Haiku: `claude-haiku-4-5-20251001`

Some schema rules and limits differ on Claude 5.5 and earlier models, so keep that difference in mind when writing schemas for these IDs.